**Q: Hi! We're scoping a self-hosted deployment of Claude Managed Agents, and I had pencilled in a week to hand-write client code that picks a second model after a refusal. Is anything built in for that?**

There is a built-in option, called model fallback. On self-hosted Claude Managed Agents, your own server can request a fallback model on your behalf. A fallback model is another model that takes over a refused request. The capability is described for the self-hosted form of Claude Managed Agents, which is the form you're planning. Read the "Model fallback" page in the Claude Platform docs before committing that week. Your client should still recognize a refused turn: the `session.status_idle` event reports it, with `refusal` in `stop_reason.type` or in `stop_details.type`.